To read what Claude Desktop has logged about Model Context Protocol (MCP) servers, open a terminal and print the files matching `mcp*.log`. Windows users do this in PowerShell with `type`:

```powershell
type "$env:AppData\Claude\logs\mcp*.log"
```

Linux and macOS both use `tail` with the options `-n 20 -F`. The Linux version points at the `.config` folder:

```bash
tail -n 20 -F ~/.config/Claude/logs/mcp*.log
```

On a Mac, the path runs through `Library` instead:

```bash
tail -n 20 -F ~/Library/Logs/Claude/mcp*.log
```